The lastminute.com listing in the Claude marketplace, found at claude.com/marketplace/plugins/lastminute-com, is a travel integration that users can add to Claude. It lets them search, compare and book three kinds of travel product: flights, hotels, and dynamic packages, a term the listing uses for a flight combined with a hotel. The options come from a global network of airlines and hotel suppliers, and the work happens directly through Claude.